A platform engineer, Ravi, is drawing a diagram of how Claude will talk to Gong for his team's internal wiki. He has sketched the Gong key and secret as variables inside the sandbox where Claude works, because that's how his own scripts hold credentials.

The diagram needs a change. For the Gong connector in Claude Tag, a component called the Agent Proxy injects the credential at the network boundary, outside the sandbox. The credential in question is the HTTP Basic pair, an access key and an access key secret, that an admin enters in the connect form under **Organization settings > Claude Tag > Claude's connectors**. Ravi should draw the Agent Proxy at the network boundary between the sandbox and Gong's HTTP API, and show the credential being added at that point.